Ingrid leads a backend team and has two requests for the AI step in her pipelines. In one workflow she wants to write the assistant's standing instructions herself. In another she wants to keep the defaults and add a single reminder.

The Claude Code Base Action (`anthropics/claude-code-base-action@beta`) covers both through `claude_args`, the input for Claude Code CLI flags. The `--system-prompt` flag sets a custom system prompt:

```yaml
claude_args: |
  --system-prompt "You are a senior backend engineer. Focus on security, performance, and maintainability."
  --allowedTools "Bash(git:*),Read,Glob,Grep"
```

The `--append-system-prompt` flag appends text to the default system prompt:

```yaml
claude_args: |
  --append-system-prompt "After writing code, be sure to code review yourself."
  --allowedTools "Bash(git:*),Read,Glob,Grep"
```

Ingrid uses the first flag for the workflow with her own instructions and the second for the one that needs only the reminder.